`created_at.gte` sets the lower bound and `created_at.lt` sets the upper bound when window polling the Compliance API Activity Feed on Claude Platform. Reusing each window's `lt` value as the next window's `gte` makes consecutive windows tile with no gap and no overlap. Keep `created_at.lt` at least 1 minute in the past so that the window's activities are already queryable; Security posture activities can take longer than that.